Wholesalers send item descriptions to a warehouse tool, and Claude assigns each one a shelf category from a fixed list that the product enforces. The developer wants a single answer to "which of my customers have to qualify?"

No single answer exists for a non-promptable offering, one where the product reliably limits Claude's instructions, output, or both. Who has to be eligible depends on what you offer and where:

- **Enterprise Frontier Safeguards (EFS) on Claude Platform:** you can serve all of the offering's end customers (your own customers). Only those who store their own safety data and review their own Safety Cases have to be eligible.
- **EFS on a cloud platform, including Claude Platform on AWS:** start with the requirements for each kind of offering.
- **Zero data retention (ZDR), on certain models:** ask your Anthropic account team how the eligibility check applies.